A developer at a booking company added a rule letting Claude Tag sessions reach a partner's host by name. Reading from the host works, but submitting data to it, which worked yesterday, now fails. The cause lies in how Claude Tag Bundle Domains behave. A Bundle Domain is a rule in a Bundle that allows or blocks requests, created through the Claude API's beta Create Bundle Domain endpoint.

Allowing a named host covers only `GET`, `HEAD` and `OPTIONS` by default. The rule also stops other methods that only the environment allowed. If her `POST` requests previously got through solely because the environment permitted them, the new rule has now stopped them. To restore them, she can change the rule's `methods` to include `"POST"` with Update Bundle Domain:

```
POST /v1/organizations/claude_tag/bundles/{bundle_id}/domains/{domain_id}
```